**Q: How do I switch output styles from the Claude Code terminal? My install is a bit old.**

The Claude Code CLI offers two ways to activate an output style, the saved instruction set that changes Claude's role, tone, and output format.

The direct way is the `/output-style <style>` command:

```
/output-style concise
```

That command requires Claude Code v2.1.269 or later, so compare your installed version against that number. The other way is to run `/config` and select a style there. The v2.1.269 requirement is attached to the `/output-style` command, so on an earlier version, pick the style through `/config`.